`"allowed_domains": []` is an invalid value on a `web_search` or `web_fetch` entry in Claude Managed Agents, and so is `"blocked_domains": []`. The API does not read an empty array as "no restriction". It answers with a 400 `invalid_request_error` on agent create or update, and on a session create or update that supplies `tools`. Two forms do express "no restriction": omitting the field, or sending `null`.

```json
{ "type": "web_search", "name": "web_search", "enabled": true, "allowed_domains": null }
```